On-demand compaction suits applications that want control over when a Claude conversation is summarized. Available in beta on Claude Platform with the `compact-2026-09-04` header, it works through a single request: the application sends the conversation with the `compaction` parameter, and Claude returns a summary where a reply would normally be. The conversation then carries on from that summary, which arrives as a signed `compaction` block and stands in for the messages it covers.